**Why an Agent SDK agent may switch approach or say it is stuck**

An agent built on the Claude Agent SDK may change tactics partway through a task, or state that it was unable to continue. Both are the typical responses after Claude gets a rejection message. The SDK's loop delivers that message when a tool is denied, for instance a tool blocked through `disallowed_tools` (Python) or `disallowedTools` (TypeScript).